The new version of projects (beta) in Claude doesn't offer Claude Science animations, the playable results that Claude makes from data that changes over time or from a simulation. A user who wants one starts a chat outside the project and asks for the animation there, for example with "Animate how these cells close the wound."